**The MCP group charter template**

The group charter template of the Model Context Protocol (MCP) is the format that every MCP working group and every MCP interest group must follow when writing its charter. A charter is the document that records a group's mission, scope, leadership, membership and operations. The requirement covers both kinds of group, although template sections marked **(WG only)** are optional for interest groups. The template is kept as `.github/CHARTER_TEMPLATE.mdx` in the `modelcontextprotocol/modelcontextprotocol` GitHub repository.